While reviewing a colleague's script, Amara notices something odd. The script runs before Claude Code's tool calls, prints a JSON verdict, and then ends with status 1 because a final cleanup step fails. Claude Code still follows the verdict, and she wonders whether that is luck.

It is defined behavior for Claude Code hooks, the commands that run automatically on lifecycle events. On an event such as `PreToolUse`, when a hook exits with a code other than 0 or 2 but prints a JSON object that passes schema validation, Claude Code ignores the exit code. The run counts as a success, and the JSON fields alone decide what happens.

One group of hooks differs. For hooks whose failure blocks the action, for example those with `onFailure` set to `"block"`, the same run counts as a failure. Amara can remove the dependence by having the script exit 0, the intended code for JSON control.